**A screen reader pass on our desktop app announces the Claude logo and then the button text. Is that expected?**

The logo shouldn't be announced. On a Claude sign-in or Linked billing button (Claude Platform OAuth, in beta), the words, such as "Link your Claude account", already name the button, so the logo is hidden from screen readers. The HTML version does this with `aria-hidden="true"` on the inline logo:

```html
<svg xmlns="http://www.w3.org/2000/svg" viewBox="0 0 24 24" width="20" height="20" aria-hidden="true">
```

A button built without HTML, in a desktop or mobile app using `claude-logo.svg`, follows the same rule. The standalone file doesn't carry that attribute, so hide the image from screen readers in your app's own button.